Film-club members ask an assistant to gather background on next week's movie, and the review pages it reads keep giving away the ending. The developer already has a `redact` function that strips spoiler paragraphs and needs somewhere to apply it.

An after hook in the SDK browser toolset, in beta for Python and TypeScript on Claude Platform, is that place. In a driver subclass, override `execute` and call the parent's version. The code that follows receives the member's result and may return a different one.

```python
class SpoilerFreeBrowser(MyBrowser):  # MyBrowser is your driver
    def execute(self, context, name, input):
        result = super().execute(context, name, input)
        return redact(result) if name == "get_page_text" else result
```

Only `get_page_text` output is altered, and results from other members pass through untouched. Because the override makes the SDK treat every member as implemented, disable any that the driver can't serve in `configs` first.